A genealogy site lets an agent comb through thousands of census pages with many agents running in the background. Its founder wants spending to stop at $5 per customer job and has been watching usage by hand.

A session budget in Claude Managed Agents (beta) caps what a session spends, and the cap includes workflow runs, the background programs of many agents that dynamic workflows start. The amount is given in cents, so $5 is "500". It has to be set when the session is created, since a budget can't be added to an existing session.

When the session reaches the budget, its runs pause. Raising or removing the budget resumes the runs that it paused, with one exception: a run that an interrupt also paused doesn't resume from the budget change. Dynamic workflows use the `multiagent_20261001` type, which isn't available on Amazon Bedrock.